**Q: We just set up a Claude Team plan. I assumed members can send artifacts to clients however they like. Is that the default?**

Only partly. On Team and Enterprise plans, an owner decides whether users can share artifacts outside the organization, and two separate settings are involved. On a Team plan, email invitations outside your organization start on, so members can invite an outside person by email. External sharing, the setting that makes "Anyone with the link" available, starts off. The exception is a Team created by upgrading a Pro, Max or Ultra account in place; in that case External sharing doesn't start off.